**From chat draft to Word file: how `/demand-draft` produces a demand letter**

The `/demand-draft` skill belongs to the litigation-legal plugin in Anthropic's claude-for-legal GitHub repository. It turns a completed demand intake (the `intake.md` file recorded for the dispute) into a letter draft, and it does so in a fixed order.

The first version appears in the conversation. The skill tells Claude to present the draft as readable plain text so the user can read it and ask for changes, and to keep revising. Nothing final is written to disk until the user approves.

A closing note called the send gate is attached to that chat presentation and to any internal preview. It is addressed to the reviewer, kept apart from the body, and removed before the letter goes out. The note describes the text as "a draft demand letter for attorney review, not a letter ready to send," states that a licensed attorney reviews, edits and takes professional responsibility before sending, and ends: "Do not send this draft unreviewed."

After approval, the `docx` skill writes the primary output to this path, where `[slug]` names the demand's folder and `[N]` is the version number:

```
~/.claude/plugins/config/claude-for-legal/litigation-legal/demand-letters/[slug]/draft-v[N].docx
```

The file is laid out as a letter with these parts in order: letterhead or sender address block, date, recipient address block, Re: line, salutation, body, closing, and the signature block specified in the intake. The body follows the selected template and the skill's drafting rules. One part carries an extra condition: the Re: line must be concise and must not reveal privileged strategy.